A sourcing lead has two versions of a housing drawing and no quick answer about which is current. To save time, he suggests attaching both to the request and letting each supplier decide which one to price.

The `supplier-quote-request` skill in the Claude for Manufacturing plugin names this as the one thing not to do on a revision mismatch. It tells Claude not to send both revisions and let the supplier work it out, while acknowledging that doing so looks helpful. The skill gives two reasons. The resulting bids are not comparable. It also tells the supplier that the plant's configuration control is unreliable, which the skill calls "a bad thing for them to know while they are pricing you." Claude is told to stop, report both revisions with their sources and dates, and leave the conflict for its owner to resolve.